**Choosing which elements a page read includes**

Off-viewport elements appear in a `read_page` accessibility tree, in the browser toolset of the Claude Platform's beta Messages API, when the value `"all"` is requested. A tree restricted to interactive elements comes from the value `"interactive"`. Leaving the choice out gives a third behavior, which is every visible element. Both values belong to the type `BetaBrowserReadPageFilter` and are passed in the parameter named `filter`.

```json
{ "filter": "all" }
```